A contractor inherits a client's Google-hosted system with no up-to-date list of what is running and no written statement of what the client needs from a move to Amazon. He needs both before proposing anything.

The first two phases of the Migration to AWS plugin, found in the Claude plugin marketplace on claude.com, address these gaps. In the Discover phase, the plugin parses the project's Terraform files (the `.tf` files defining the infrastructure) to build an inventory of Google Cloud Platform (GCP) resources. In the Clarify phase, it gathers migration requirements through a structured questionnaire. These come ahead of the remaining phases, Design, Estimate and Execute, so the inventory and requirements exist before services are mapped to Amazon Web Services (AWS). To begin, the contractor points the plugin at the client's Terraform project and prompts, "Migrate my GCP infrastructure to AWS".